A shop foreman has been burned by quotes that quietly supposed his mills could hold a tight callout. He wants any such supposition written where someone will challenge it before the job is priced.

Anthropic's claude-for-manufacturing plugin shows this in the worked example (sample data) of its geometry estimate contract, the plant's internal description of how a part would be made. Operation 20 mills a bore toleranced +0.001/-0.000 in, the key characteristic KC-1, and states its process choice:

```yaml
assumptions: ["bore reamed to hold KC-1"]
```

The flatness callout becomes an entry in `questions_for_estimator`:

```yaml
  - "KC-3 flatness 0.001 in on datum A: op 30 assumes it is held by facing on the VMC, no grind. Confirm against demonstrated capability."
```

The estimator is asked to confirm that facing on the mill holds the flatness without grinding. The operation list is confirmed at Gate 3, the estimator's review, and only then derived into hours.